A market analyst at a furniture wholesaler is building an AI agent to follow competitors' websites. Plain searching covers only part of the job, since he also wants to pull data from pages, map sites and crawl through them. He asks whether one connector handles all of that. According to its listing in the Claude marketplace on claude.com, Nimble connects AI agents to the live web with four capabilities: search, extraction, mapping and crawling. The listing calls them "vertically-tuned", and it describes tuning per domain through focus modes such as shopping and news. The four capabilities show up in the connector's tool names, among them `nimble_search`, `nimble_extract`, `nimble_map` and `nimble_crawl_run`.